The Kolena plugin in the Claude plugin marketplace is made by Kolena itself, as its "Made by" field shows. Its listing on claude.com also carries the label "Anthropic verified." The plugin lets users run documents through their Kolena Agents from a conversation, using their own Kolena sign-in and permissions.